**Same scores, higher cost: one or two sequential calls per turn**

An agent that makes a single lookup, or two in sequence, on each turn gains nothing from moving those calls into a script. Anthropic saw this in internal testing on a production Claude model: across airline, retail and telecom tasks, scores did not move while cost went up roughly 8 percent. The benchmark was τ²-bench. The feature under test was programmatic tool calling, which on the Claude API has Claude invoke tools from within a code execution container and requires tool version `code_execution_20260120` or newer.